`max_tokens` and `model_context_window_exceeded` are the `stop_reason` values that mark a Claude Messages API response as cut short by the token limit or the context window. Appending a notice tells the reader that the output is incomplete; continuing generation from where it stopped is the other option. A Python version of the notice approach:

```python
def handle_truncated_response(response):
    text = next((block.text for block in response.content if block.type == "text"), "")
    if response.stop_reason in ["max_tokens", "model_context_window_exceeded"]:
        if response.stop_reason == "max_tokens":
            note = "[Response truncated due to max_tokens limit]"
        else:
            note = "[Response truncated due to context window limit]"
        return f"{text}\n\n{note}"
    return text
```